A tester on a catering-quote product is writing a script for the moment a catering company agrees to cover its own Claude usage. She needs to know what she should see on screen after each click.

Linked billing, part of the beta Claude Platform OAuth service, follows a fixed order:

1. She clicks the "Link your Claude organization" button in the product, and the browser sends the click to the product's back end.
2. The back end redirects the browser to Claude's approval page on `auth.claude.com`.
3. She signs in there and approves the app, which requires the Admin or Billing role in the customer's Claude organization.
4. `auth.claude.com` redirects the browser back with a one-time code, and the browser delivers the code to the back end.

Her script also covers an account with neither role, which can't approve.